"More expensive than the current winner" became "cheaper than the current winner" in one measured Claude cost search after a single input to the estimate changed. The first estimate for a low-effort candidate used token usage from the incumbent, the passing configuration to beat, which ran at higher effort; the result was 2.8× too high. Such a mismatch inflates the figure by about the ratio between the efforts. The fix is to use usage recorded from a low-effort run, which is called effort-matched projection.